**The 250-commit limit when authors are excluded**

A Claude Approvals policy can keep a pull request's known authors out of a set of approvers by listing `"!pr/authors"`. Once that policy is enforced, commit count matters: 250 commits is the most such a pull request can carry. An author resolves an oversized one by squashing down to that number or below, then force-pushing. Until then, GitHub marks the **Claude Approvals** check **Action required**, under the title **Too many commits to tell who wrote it**.